**How an MCP SDK's tier was to be computed**

Placing a Model Context Protocol (MCP) SDK in Tier 1, Tier 2 or Tier 3 was designed to depend on three things together: how well it does on conformance tests of protocol features, what its GitHub support stats show, and how good its documentation is according to its own report. Of these, documentation is the input marked as self-reported. The table that combined the three measures into a tier was called the requirements matrix, and it appeared in SEP-1730, the SDKs Tiering System proposal created on 2025-10-29 and since finalized.